**Q: Does the Anthropic Terraform provider have its own custom formatting rules that I need to learn? I figured a company repo would.**

It doesn't define a custom format. The code style for anthropics/terraform-provider-anthropic is gofmt, the standard code formatter for Go. The repository gives you a script that applies it:

```sh
$ scripts/format
```

The provider's pull request process asks contributors to follow the code style when making their changes, so run `scripts/format` on your branch before you open a pull request. The contributing guide's code style instructions consist of gofmt and this script.